Usage tiers on Claude Platform on AWS are fixed steps, each combining a set of rate limits with a monthly spend cap. A move to a higher tier lifts the rate limits and the cap together. Promotion can happen automatically as the organization accumulates a history of paid AWS Marketplace invoices. The **Rate limits** page in the Claude Console carries a badge that reads **Custom tier** for all Claude Platform on AWS organizations, regardless of which usage tier they are on.